In-house counsel who own many matters at once need entries that can be compared and rolled up into a status view. Anthropic's litigation-legal plugin, published in the claude-for-legal GitHub repository, meets that need with a single YAML log in which every matter gets a row of the same shape. The log is `~/.claude/plugins/config/claude-for-legal/litigation-legal/matters/_log.yaml`, and the step that adds a schema-conforming row to it whenever a new matter arrives is part of the `/matter-intake` skill.